Email invitations, a beta way to share a Claude artifact with specific people, don't work for every artifact. Two kinds are excluded. The first is an artifact that connects to other websites. The second is an artifact containing an uploaded file that is still being checked or that didn't pass the check. The artifact's "Share" menu tells you when one of these restrictions applies.